**As far as I know, a `tool_result` on the Messages API has to contain the finished output. Is that still the only option?**

Not since December 9, 2026, when Anthropic launched async tools on the Messages API. With async tools, your application can reply to a slow tool call immediately, using a `tool_result` block that carries this field:

```json
"status": "running"
```

Claude then keeps working, and your application sends the tool's actual result once it's ready.

The launch also introduced a wait tool, which you declare in `tools`. Claude calls it when it has nothing else to do or say until a result arrives.

Support depends on the platform and the model, so check "API support for async tools" for the ones you use.